The `matter-workspace` skill belongs to the regulatory-legal plugin in Anthropic's claude-for-legal GitHub repository. It manages matter workspaces, where a matter workspace is a space that keeps one client's or engagement's context separate from every other. The skill can create, list, switch, close or detach the active matter. Its description names two occasions for using it: when a practitioner works across multiple clients or matters and needs one engagement's context kept apart from another, and when a substantive skill needs to know which matter it is working in.